Keeping prompts from a customer comes down to who holds the bucket. A customer who holds it can read records that show part of the platform's prompts and instructions, and might infer added text if they also send the Claude requests. For a platform with this need, the answer in Enterprise Frontier Safeguards (EFS) is to hold the bucket itself instead of using the customer's own bucket.